`client.beta.organization.users.sign_out`, in the Python SDK, sends the beta Admin API member sign-out for a Claude Enterprise organization:

```python
client = anthropic.Anthropic()

user = client.beta.organization.users.sign_out("user_01AbCdEfGhIjKlMnOpQrSt")
```

Every app that holds one of this member's OAuth tokens issued for the organization has to sign in again afterward, whether it is Claude Code, a third-party app, or something else. A token nearly always stops working immediately. The upper bound is one hour, so it may keep working for that long.